**Admin API key: accepted and rejected Terraform resources**

The Admin API key has partial reach in the Anthropic Terraform provider on the Claude API.

- Accepted: workspaces, workspace members, external keys, OpenTelemetry destinations and organization user data sources. Use an `org:admin` token when changing members, external keys or destinations.
- Rejected: every Claude Managed Agents resource.
- Rejected: service accounts, workspace service accounts, federation issuers, federation rules and federation rule workspaces, because those endpoints need an `org:admin` token.

An `org:admin` token comes from a federation rule with that OAuth scope or from a login made with `--scope org:admin`.